`fallbacks` can't be set on a request that passes through client-side fallback, the beta Claude SDK middleware that retries refused Messages API requests. The combination raises an error. The fix is to send such requests from a client that has no middleware. In Python, that can mean keeping two clients:

```python
from anthropic import Anthropic, BetaRefusalFallbackMiddleware

retrying_client = Anthropic(
    middleware=[BetaRefusalFallbackMiddleware([{"model": "claude-opus-4-8"}])],
)
plain_client = Anthropic()  # use this one for requests that set fallbacks
```